**Q: Once someone is three screens into Linked billing approval, can they still back out? And will they remember which app sent them?**

Yes on both counts. Each screen of the Linked billing approval page carries your app's name and a **Cancel** button. That covers **Select an organization**, **How it works**, **Set a monthly spend limit** and the last screen with **Link and authorize**.

Since Cancel is available throughout, your app should be ready for it at any stage: no connection is made, and your app receives `access_denied` when the browser returns. Linked billing is offered in beta under Claude Platform OAuth, where behavior may change.